The Lifesight connector links Claude to a user's workspace on Lifesight, a marketing measurement platform. Once the link is in place, the user asks natural-language questions to explore what the workspace holds. The subjects that Lifesight lists are channel contributions, saturation, causal attribution, geo experiments, creative and tactic spend, data-source health, spend anomalies and saved plans.